**My WebSocket MCP server drops its connection to Claude Code whenever it sends a very large result. It used to work. What happened?**

You have probably hit the 16 MiB message limit. Claude Code 2.1.295 (October 8, 2026) changed how it treats WebSocket (`ws`) MCP servers: a message larger than 16 MiB is no longer parsed, and it closes the connection. Switching transports won't get you around this, because the other MCP transports already had the same limit and the release brought `ws` in line with them. Keep each message your server sends from exceeding 16 MiB.